**`--google-cloud-project` and `--google-cloud-workspace-id`**

`--google-cloud-project` and `--google-cloud-workspace-id` are `ant` CLI flags that give the Google Cloud project ID and Anthropic workspace ID for Claude Models on Google Cloud (Anthropic managed). Environment variables can supply the same values instead. Sign-in goes through Google with `gcloud auth application-default login`, and `ant auth login` doesn't apply on this platform. Use the latest `ant`, 1.43.0 or later.

```bash
export ANTHROPIC_GOOGLE_CLOUD_PROJECT="my-project"
export ANTHROPIC_GOOGLE_CLOUD_WORKSPACE_ID="wrkspc_..."
gcloud auth application-default login
```